`filename` and `mime_type` are two attributes on the object that `client.files.retrieve_metadata` returns in the Anthropic Python SDK. Given the ID of a file stored in the Claude Files API, the method supplies the file's name and its MIME type.

```python
file_info = client.files.retrieve_metadata("file_011CNha8iCJcU1wXNR6q4V8w")
print(f"Filename: {file_info.filename}")
print(f"MIME type: {file_info.mime_type}")
```

No beta header is involved, because the Files API is out of beta, but the SDK must be version 0.124.0 or later. The Files API cannot be used on Amazon Bedrock or Google Vertex AI.